# How to limit where `/cd` can move a Claude Code session

The `/cd` command moves a Claude Code session to another directory, and `Cd` permission rules decide which destinations are acceptable. Claude cannot invoke `Cd` as a tool, so these rules come into play only at the moment you type `/cd`.

1. **Decide whether you need rules.** Without any `Cd` rule, `/cd` asks you to trust a directory that is unfamiliar.

2. **Add an allow rule to create an allowlist.** One `Cd` allow rule is enough to put `/cd` in allowlist mode. From then on, the command refuses unless the resolved target matches one of your allow rules.

   ```json
   {
     "permissions": {
       "allow": ["Cd(~/code/**)"]
     }
   }
   ```

3. **Pick the wildcard by depth.** The anchors `//`, `~/`, and `/` are the ones Read and Edit rules use, but a `Cd` pattern is compared with the entire directory path and is not gitignore-style. A single `*` stands for exactly one path segment, and `**` spans segments. When a pattern ends in `/**`, the named root matches too.

4. **Test against real paths.** The rule above accepts `~/code` and everything below it, and nothing outside `~/code`. Replacing it with `Cd(~/code/*)` would accept `~/code/app` while rejecting both `~/code/app/src` and `~/code`. A pattern such as `Cd(**/node_modules)` matches a `node_modules` directory at any depth beneath the current directory, though not `node_modules/pkg`.